When request headers disagree with the body, or a required header is absent or malformed, a Model Context Protocol (MCP) server on Streamable HTTP revision 2026-07-28 has two obligations in its rejection. The HTTP status MUST be `400 Bad Request`, and the reply MUST also contain a JSON-RPC error response, so a bare status is not enough from the server. That error uses code `-32020`, a value taken from the block of codes the MCP specification sets aside for protocol-defined errors. Its name is `HeaderMismatch`.